**Q: My code peeks at the first few streamed events from a Claude message thread, then moves on and keeps the stream object around. Harmless?**

No, that's a trap. The SDK helper for message threads (beta header `message-threads-2026-08-12`), which manages a conversation that the server holds for a short time, records a response when its stream reaches the `message_stop` event. The normal path is therefore to read the stream all the way through.

When you choose to stop sooner, end the stream explicitly so that the thread is free for its next turn. In the Python SDK, leave the `with` block. In the TypeScript SDK, leave the loop or call `abort()`. Holding an unfinished stream open while you start the next turn skips that step.